If a trial site enrolls someone who was not eligible, gives the wrong dose, does not obtain informed consent, or leaves a serious adverse event (SAE) unreported, the event touches either a participant's safety, rights or welfare, or the integrity of the data and the study's results. Those two kinds of impact are the test that Anthropic's clinical-trial-protocol skill, which drafts preliminary protocols, uses to classify a departure from the protocol as a major deviation.